**Questions and answers: finding skill usage through the Claude API**

*Which Claude API endpoint reports how skills were used?*

The operation is called Get Skill Usage. It belongs to the organization analytics part of the API, and the reference page that covers it on platform.claude.com is titled "Skills".

*What are its method and path?*

It is a `GET` request, and the path is `/v1/organizations/analytics/skills`. Read from left to right, the segments are `v1`, `organizations`, `analytics` and `skills`. The segment `organizations` is plural in the request path, whereas the address of the documentation page uses the singular: https://platform.claude.com/docs/en/api/organization/analytics/skills.

*What does a request return?*

Get Skill Usage returns per-skill usage, so the usage is broken out by individual skill.

*What period does the usage cover?*

The endpoint reports on a given day. An analyst who wants to see usage skill by skill for one particular day is asking the question that `GET /v1/organizations/analytics/skills` answers.

*How are the results paged?*

Pagination on this endpoint is cursor-based. Pagination is the practice of splitting a list of results into pages, and a cursor is a marker that identifies where in the list the next page should begin. A client reading a day's skill usage therefore advances through the pages by cursor.